**Why switch off changes I already decided to keep? Each one passed its test in my Claude API latency search, so this feels like paying twice.**

The removal check does two jobs. First, it gives each kept change its share: with that one change taken away and the rest left on, you see how the result's seconds, quality and cost per task move. The earlier test compared the change with the baseline, your current setup, and not with the result you plan to ship. Second, it trims the result. If removing a change leaves the thing it targets measurably the same, the change is taken out, because a result with fewer changes is the better one.